**Writing the plant profile in Claude for Manufacturing**

Claude for Manufacturing, a plugin in the GitHub repository anthropics/claude-plugins-official, includes an `onboarding` skill that sets the plugin up for one plant. Its interview builds a profile, the `## Plant context` memory block that the other skills read. Step 11 is where that profile is saved. The skill instructs Claude to show the full profile, write it once it is approved, and render the config profile page, which is the plant's readable HTML record of the block. The file `reference/config-profile.md` fixes the format and the field names.

Showing and writing are kept apart by a rule titled "Two turns, never one." The turn in which the complete Plant context draft first appears has to end there, with a plain request for a yes. Only in a later turn, after an explicit yes given with the draft on the screen, may the block be written and the config page rendered or published. Earlier instructions such as "set us up," "carry on" and "use what you have" started the work, but they cannot approve a draft that nobody had seen when they were said.

The request offers two answers. A reply of "yes" covers the files and both private pages, so that every new task finds them. The narrower reply is "yes, folder only".

The order of writing is the two files that `plant_setup.py find` names, followed by the two pages. The profile is saved at `profile_path`, where each commercial rate appears as its state only, and the rate values are saved at `rates_path`. The export folder is never a destination. When nothing is writable, Claude is to say so, print both, and stop.